The format guidance in the canva-creator skill, part of Anthropic's small-business plugin, sets the export type and dimensions of a Canva design by the channel where it will appear. All four channels it covers use `png`, and only the size differs.

| Channel | Type | Dimensions |
|---|---|---|
| Instagram feed | `png` | 1080×1080 (square) |
| Instagram story / Reels cover | `png` | 1080×1920 |
| Facebook feed | `png` | 1200×630 |
| Email header | `png` | 600×200 |